# Editing guide: where tool descriptions live in C#, Go and Java

A technical writer asked to improve the wording of a team's Claude tools needs to know where the words are. A tool has one description of its own and may have one for each parameter. With the beta tool runner in the Claude SDKs, the location differs by language.

**Java: search for two annotations.** `@JsonClassDescription` on the input class is the tool's description. `@JsonPropertyDescription` on a public field describes that parameter.

```java
@JsonClassDescription("Get the current weather in a given location")
static class GetWeather {
    @JsonPropertyDescription("The city and state, e.g. San Francisco, CA")
    public String location;
}
```

**Go: check two kinds of tag.** A parameter's text can be inline, as `description=...` within `jsonschema:`, or stand alone in `jsonschema_description:"..."`. Look for both, or some fields will be missed. The tool's own description is the second argument of `toolrunner.NewBetaToolFromJSONSchema`.

```go
Location string `json:"location" jsonschema:"required" jsonschema_description:"The city and state, for example, San Francisco, CA"`
A        int    `json:"a" jsonschema:"required,description=First number"`
```

**C#: open the `Definition`.** In Anthropic's example pattern, the `BetaTool` inside a `BetaRunnableTool` holds `Name`, `Description` and `InputSchema` side by side. Parameter text is part of the `JsonElement` stored for each key in `Properties`, and `Required` names the mandatory keys.

```csharp
Description = "Get the current weather in a given location.",
InputSchema = new InputSchema
{
    Properties = new Dictionary<string, JsonElement>
    {
        ["location"] = JsonSerializer.SerializeToElement(
            new { type = "string", description = "The city and state, e.g. San Francisco, CA" }
        ),
    },
    Required = ["location"],
},
```

If the edit extends to renaming a C# tool, change two lines. The same value is assigned to `Name` on the outer `BetaRunnableTool` and to `Name` on the inner `BetaTool`.